A subtitle-localization tool needs two queues for failures from its bulk Claude jobs: one for an engineer to repair, one to resend automatically. The developer cannot find the field that separates them.

In Anthropic's Python SDK, an `errored` result from the Message Batches API holds its error type at `result.result.error.error.type`, with `error` appearing twice. When the value is `invalid_request_error`, the request body must be fixed before it is sent again. Server errors can be retried directly, unchanged.

```python
import anthropic

client = anthropic.Anthropic()
repair, resend = [], []
for result in client.messages.batches.results("msgbatch_01HkcTjaV5uDC8jWR4ZsDV8d"):
    if result.result.type == "errored":
        if result.result.error.error.type == "invalid_request_error":
            repair.append(result.custom_id)
        else:
            resend.append(result.custom_id)
```

Both lists hold `custom_id` values, the labels assigned to the requests when the batch was created.